A developer who edits an earlier turn and then calls Claude Haiku 5.5 with thinking disabled should remove the thinking blocks from that turn on, or avoid the edit by only appending to the history. Setting `thinking: {"type": "disabled"}` does not exempt blocks produced earlier: with just the beta header added, such a request was seen to report `thinking_mismatch_allowed`. That entry comes from the Claude API's preserved-thinking prefix check, which compares what precedes each replayed block with the conversation that the block recorded.